Ahead of a tournament weekend, the developer of a chess-club scoring assistant wants to fix its pairing instructions at one known revision. She has been guessing revision numbers from upload dates in her calendar.

The instructions are a custom skill attached to a Claude Managed Agents agent, and Claude Platform's Skills API reports its versions: call `GET /v1/skills/{id}/versions` with the skill's ID. The agent's skill reference has an optional `version` field that takes a specific version number or `"latest"`, the default. In the Python SDK:

```python
agent = client.beta.agents.create(
    name="Pairing Agent",
    model="claude-opus-5-6",
    system="You pair players for chess tournaments.",
    skills=[
        {"type": "custom", "skill_id": "skill_abc123", "version": "latest"},
    ]
)
```

To pin the skill, she replaces `"latest"` with a version number from the list. Omitting `version` means `"latest"`, for custom and Anthropic skills alike.